**Is fail-open enough to ride out a Postgres blip?**

*I left our Claude apps gateway on the default fail-open behavior, so I figure a brief Postgres outage can't interrupt anyone. Am I missing something?*

You're missing the routing layer. Fail-open means the gateway lets a request proceed when its spend check can't reach Postgres or times out. That only helps while your load balancer or orchestrator is still routing traffic to the gateway, because a request that never reaches a replica can't be let through.

The setting for this case is `store.readiness_grace_seconds`. It keeps gateway replicas passing their readiness check through a short outage of the store, so they keep receiving requests and fail-open can take effect.